**Q: Could something an agent read on a webpage today affect a different session next week? We use memory stores in Claude Managed Agents.**

It could, if the agent can write to the store. In Claude Managed Agents (beta), later sessions read saved text in a memory store as trusted memory. A webpage is untrusted input, and its text can tell the agent to use a capability it holds, including saving to memory.

A store is attached as `read_write` by default. For an agent that reads any untrusted input, such as webpages, search results, tickets, emails or uploads, attach the store as `read_only` unless the agent must write to it.